**I remember that Claude Code teammates in split panes didn't pick up my session's effort level. Is that still the case?**

Only on versions before v2.1.186. Those earlier Claude Code versions did not pass the lead's session effort to teammates in split-pane mode, the display mode where each teammate has its own pane. From v2.1.186, split-pane teammates follow the default for experimental agent teams: a teammate running on the lead's model inherits the lead's effort level. The lead is the session that coordinates the team.

That default is stated for teammates on the same model as the lead, so check which model a teammate runs on before assuming it shares the lead's effort level.